**`requiredMaximumVersion` and updates**

`requiredMaximumVersion`, the Claude Code managed setting that names the newest version an organization allows to start, also affects what gets installed. On native and npm installs, background auto-updates skip any version above that ceiling, and so does the `claude update` command. With a ceiling of `"2.1.345"`, for instance, those updates pass over releases newer than 2.1.345. The key requires Claude Code v2.1.163 or later.